Capping an identity provider (IdP) group's Claude Code spend on Google Cloud does not create one pot for members to draw down together. Each developer inherits the cap as an individual default, and organization-wide caps behave the same way. Administrators can also cap a single user, and any cap can run daily, weekly or monthly. These spend limits are a feature of the self-hosted Claude apps gateway.